The architecture-critic is a subagent that Step 5 of the code-modernization plugin's `modernize-transform` command spawns once a legacy module has been rewritten, tested and documented. Its job is to review the new code against best practice for the target stack, the technology the module was moved to. Claude is told to apply the feedback rated HIGH severity. The remaining findings are listed in the module's notes, `TRANSFORMATION_NOTES.md`.